**Loud failures at night, a quiet one at the planning desk**

A catering company passes files to Claude as web links in two places: a nightly message batch that reads supplier invoices, and a Claude Managed Agents session that plans a wedding menu from a venue PDF. After an admin changed a Console setting, the batch showed errors, while the agent kept chatting without the PDF.

Both symptoms come from turning off **Allow images and PDFs by URL**. In a message batch, each request with a `url`-sourced image or PDF gets an `errored` result. A Managed Agents session instead continues without the file, including one sent before the setting was turned off.

Switching the setting back on does not give the dropped PDF back to the agent. The developer must send it again in a new message. Base64-encoded and `file_id` sources keep working while the setting is off.